**Sketching the timeline for a charting library's coding agent**

Maintainers of an open-source charting library are drawing a sequence diagram for their coding agent, whose `run_tests` tool takes 4 minutes. They can't agree on where those minutes are spent.

With async tools on the Claude API, the example flow on `claude-opus-5-6` has three requests. Request 1 carries the user's task, and Claude calls `run_tests`. Request 2 goes out right away with a `run_tests` result marked `status: "running"`. Claude says that the tests are running and calls `wait`, the tool that lets it wait for a result.

The 4 minutes fall between requests 2 and 3, while the application leaves the `wait` call unanswered. When the tests finish, request 3 adds a result for `wait` and a second `run_tests` result with the outcome, and Claude reports which test failed. `run_tests` must be a custom tool, with the wait tool declared in `tools`.